A real estate startup's developer adds document uploads to a lease-summary tool. His organization has a legacy zero data retention (Legacy ZDR) arrangement. The upload to `/v1/files` works, and he takes the lack of an error as a sign that nothing is being kept.

That inference is wrong. The Files API is marked "No" for ZDR in the Claude API feature eligibility tables. Under Legacy ZDR and Enterprise Frontier Safeguards ZDR (EFS ZDR, in beta), the API can't be relied on to block a "No" feature. Unless the row's Details column says otherwise, data the feature handles falls outside the arrangement and follows the feature's documented retention policy.

For the Files API, files are retained until they are explicitly deleted or reach their configured expiration. He should check each feature's row, including Details, before adding it, and delete uploaded files he doesn't want kept.